Six optional settings shape how a Managed Agents agent on Amazon Bedrock fetches URLs. Hosts are limited with `allowed_domains` or excluded with `blocked_domains` (never both together), the tool is switched with `enabled`, fetched text is capped per call with `max_content_tokens`, approval is governed by `permission_policy`, and the origins of fetchable URLs are chosen with `url_sources`. The Anthropic Terraform provider groups these in `tools.agent_toolset_20260401.configs.web_fetch` on the `anthropic_beta_bedrock_agent` resource.

```terraform
tools = [{
  agent_toolset_20260401 = {
    configs = [{
      web_fetch = {
        blocked_domains    = ["ads.example.com"]
        max_content_tokens = 5000
      }
    }]
  }
}]
```